**Q: I'm going through the dependencies credited in anthropics/skills. I remember imageio and imageio-ffmpeg both being listed as BSD. Is that right?**

Yes. The `THIRD_PARTY_NOTICES.md` file in Anthropic's anthropics/skills repository places both under the BSD 2-Clause License and reproduces that license's text below them. The versions and copyright lines differ:

- **imageio 2.37.0**, Copyright (c) 2014-2022, imageio developers
- **imageio-ffmpeg 0.6.0**, Copyright (c) 2019-2025, imageio

Despite the similar name, FFmpeg itself is a separate entry in the file. FFmpeg 7.0.2 appears under the GNU General Public License v3.0, not in the BSD 2-Clause group.